**Comparing the Japanese and English descriptions of Legal Brain Agent**

The Claude marketplace page for Legal Brain Agent (「LegalBrain エージェント」) describes the product in Japanese and then in English. Both texts concern the same MCP server, the component that connects Claude to a Japanese legal database, but they differ in some details.

| Point | Japanese text | English text |
|---|---|---|
| Developer | Not named | Bengo4.com, called "Japan's leading legal platform" |
| Documents users can draft | 法的書面 (legal documents), 経営陣向けの報告書 (reports for executives), 交渉資料 (negotiation materials), 社内規程 (internal regulations) | "reports for executives, negotiation materials, and internal regulations" |
| Basis for drafting | The agent's answers | The agent's answers |
| Where drafting happens | In Claude | "directly within Claude" |

Someone who reads only the English learns that Bengo4.com developed the server but misses one drafting example, legal documents, which appears only in the Japanese list. A reader of the Japanese alone sees four document types and no developer name. Taken together, the two texts give four kinds of document that a user can write in Claude on the basis of the agent's answers. Each list is offered as a set of examples, with "such as" in English and 「といった」 in Japanese.

After both descriptions comes a "Tools" heading with one entry, `ask_legalbrain`, the only tool shown for the server. No separate drafting tool is listed, and both texts place the writing of documents in Claude itself.